**Review comments on a Ruby `rescue` block for linked billing**

The code below uses the Anthropic Ruby SDK to call `/v1/messages` with linked billing (Claude Platform OAuth, beta), which bills a customer's Claude organization. The `send_billed_request` and handler methods are the team's own.

```ruby
begin
  send_billed_request(customer)
rescue Anthropic::Errors::PermissionDeniedError
  ask_customer_to_link(customer)
end
```

**Comment 1.** `PermissionDeniedError` covers every `403`, so the class alone can't justify a link prompt. Read `error_code`, which `/v1/messages` sends in `error.details.error_code` alongside `error.type` and `error.message`.

**Comment 2.** Route `user_profile_billing_not_authorized` and `user_profile_not_billable` to one diagnosis. A request that matches causes of both, like a wrong credential for a customer who isn't linked, can return either code.

**Comment 3.** Nothing handles `402`, whose class is `Anthropic::Errors::PaymentRequiredError`.

```ruby
begin
  send_billed_request(customer)
rescue Anthropic::Errors::PermissionDeniedError => e
  case e.error_code.to_s
  when "user_profile_billing_not_authorized", "user_profile_not_billable"
    check_causes_of_both_codes(customer, e)
  else
    handle_other_403(customer, e)
  end
rescue Anthropic::Errors::PaymentRequiredError => e
  handle_402(customer, e.error_code)
end
```

**Comment 4.** Two gaps remain. The linked billing `401` and `503` errors have no error code, so they need matching on status and `error.type`. Also, `linked_organization_billing_unavailable` can arrive inside a streamed reply.

**Comment 5.** Sibling services need different names. Java and PHP catch `PaymentRequiredException` and `PermissionDeniedException`, then call `errorCode()` in Java or `getErrorCode()` in PHP. C# catches `AnthropicPaymentRequiredException` and `AnthropicForbiddenException` and reads `ErrorCode`. Python and TypeScript use `PaymentRequiredError` and `PermissionDeniedError`, with `error_code` and `errorCode` respectively. Go has only `*anthropic.Error` for all statuses, so it checks `StatusCode` and calls `ErrorCode()`.